Priya leads a team building a desktop client that connects to many third-party tool servers. A colleague proposes skipping all safety checks for any tool that labels itself harmless. Can those labels carry that weight?

The labels are MCP tool annotations, which servers provide to help clients understand a tool's behavior. Four are listed in the best practices reference of the mcp-builder skill (anthropics/skills repository), and all four are booleans:

| Annotation | Default |
|---|---|
| `readOnlyHint` | false |
| `destructiveHint` | true |
| `idempotentHint` | false |
| `openWorldHint` | true |

The reference attaches a warning: "Annotations are hints, not security guarantees. Clients should not make security-critical decisions based solely on annotations." Priya's client can read the annotations to understand what each tool says about itself, but dropping safety checks on that basis alone is the kind of decision that the guidance rules out.